**Anthropic SDKs for Claude API version `2026-10-21`: gateway setups**

C# v13, Go v2 and Java v3 clients hold a single credential. Their predecessors, C# v12, Go v1 and Java v2, sent both an API key and an authentication token when a client had both, each in its own header. An integration that used this to present a token to a gateway and a key to the Claude API behind it has to change its code during the upgrade. The new approach sets the key as an `X-Api-Key` header by hand, and the gateway removes its `Authorization` header before forwarding.